# Automatic compaction inside Claude Code subagents

A subagent in Claude Code is a specialized assistant that works in its own context window, separate from the main conversation. Subagents support automatic compaction. The trigger depends on the subagent's own context: compaction starts as that context approaches a token threshold called the auto-compact window. The `CLAUDE_AUTOCOMPACT_PCT_OVERRIDE` environment variable applies to subagents as well.

## Where compaction is recorded

Claude Code writes each compaction event to the subagent's transcript file. Transcripts are stored as `agent-{agentId}.jsonl` under `~/.claude/projects/{project}/{sessionId}/subagents/`. An entry looks like this:

```json
{
  "type": "system",
  "subtype": "compact_boundary",
  "compactMetadata": {
    "trigger": "auto",
    "preTokens": 167189
  }
}
```

`preTokens` counts the tokens in use before the compaction happened, so this subagent had used 167,189.

## Giving one subagent an earlier trigger

From Claude Code v2.1.296, the frontmatter field `autoCompactWindow` makes a single subagent compact sooner than it otherwise would. The field takes a token count of `100000` or more, written as a plain integer:

```yaml
---
name: log-reader
description: Reads long log files and reports the errors it finds
autoCompactWindow: 200000
---
```

## How the field combines with the environment variable

`CLAUDE_CODE_AUTO_COMPACT_WINDOW` is an environment variable that also sets a window. When it is set alongside the field, the subagent uses whichever of three numbers is lowest: its `autoCompactWindow` value, the model's context window, and the window from the variable. A `log-reader` with `200000` in its frontmatter therefore gets a smaller window if the variable sets a smaller one. Before v2.1.312, the field had no effect while the variable set the window.